Nino keeps the books for a small furniture importer in Georgia. Her records sit in several places: waybills in one system, accounting in another, and bank accounts in a third. She would like to type an ordinary question and have Claude work with those systems for her.

Waybill.ge, a plugin listed in the Claude marketplace, is made for that. According to its listing, it connects Claude to a company's financial systems in Georgia and lets users work with them in plain language. The listing covers issuing and tracking RS.GE e-waybills and e-invoices, viewing petroleum special invoices, read-only questions about accounting, deliveries, vehicles and bank accounts, and lookups in the public company registry (NAPR) and official NBG exchange rates. Nino can find it at claude.com/marketplace/plugins/waybill-ge, and once Claude is connected to her company's systems she can phrase requests in everyday words.